**When Claude fetches a research paper PDF, how do I spot that in the response and get at the file?**

Check the `source` object of the document block. When the Claude API's web fetch tool retrieves a PDF, it returns the content as base64-encoded data: `source.type` is `"base64"`, `source.media_type` is `"application/pdf"`, and `source.data` holds the encoded string, which you base64-decode.

```json
{
  "type": "web_fetch_tool_result",
  "tool_use_id": "srvtoolu_02",
  "content": {
    "type": "web_fetch_result",
    "url": "https://example.com/paper.pdf",
    "content": {
      "type": "document",
      "source": {
        "type": "base64",
        "media_type": "application/pdf",
        "data": "JVBERi0xLjQKJcOkw7zDtsOfCjIgMCBvYmo..."
      },
      "citations": { "enabled": true }
    },
    "retrieved_at": "2025-08-25T10:30:02Z"
  }
}
```

A fetched article, by comparison, can arrive with `"type": "text"` and `"media_type": "text/plain"`, with readable text in `data`. Branching on those two fields lets one handler deal with both.